A release manager gates deployments on a latency figure. Now that her team splits load tests across several processes, she doubts the number: averaging percentiles from separate generators would be wrong, and the p99 on screen during the run didn't match the final one.

The MCP Inspector CLI avoids averaging. With `--load-workers <n>`, workers send back their counts, error tallies and latency histograms, and the CLI merges them exactly, as if one recorder had seen every call. The summary gains `"workers": n`, and thresholds and baselines judge this merged result.

Traffic stays consistent as well. Each worker's rate grid is offset so the processes interleave into one even spacing, and the per-call placeholders `{{seq}}` and `{{worker}}` stay unique across workers.

The mismatch comes from the progress lines, which add up every worker's latest report but show the slowest worker's p50 and p99. The final summary's latencies are exact.